A comic-book lettering tool saves each script that its Claude agent revises under whatever name the script arrives with. The developer has been growing a cleanup function that strips slashes and odd characters, and keeps finding cases that it misses.

A simpler approach suits Claude Managed Agents. The `Filename` of a session file was chosen by the agent or by the person who uploaded it, so it should not decide the local path. The file ID does that instead. With the Anthropic Go SDK, the tool makes one directory per session, writes each file under its ID, and prints the name beside the ID for reference. Here `f` is a listed file and `data` is its downloaded content.

```go
outDir := filepath.Join("session_files", session.ID)
if err := os.MkdirAll(outDir, 0o755); err != nil {
    panic(err)
}
if err := os.WriteFile(filepath.Join(outDir, f.ID), data, 0o644); err != nil {
    panic(err)
}
fmt.Printf("%s %q\n", f.ID, f.Filename)
```